A newsroom's developer is building a chat command that logs a reporter out of Claude everywhere after a phone goes missing. She is unsure what payload to send and how to tell that it worked.

No payload is needed. In the Claude Enterprise Admin API, the beta sign-out request has no body and takes only the member's `id`, which the List members endpoint returns. With a key holding `read:members` and `write:members` in `ANTHROPIC_API_KEY`, the Python SDK can do both steps, and it sends the `anthropic-beta: admin-user-sign-out-2026-10-08` header itself:

```python
client = anthropic.Anthropic()

users = client.organization.users.list(email="jane@example.com")

for user in users:
    client.beta.organization.users.sign_out(user.id)
```

Success returns 200 with the member object, which includes `id`, `email`, `name`, `role`, and `added_at`. The role and other fields are unchanged, so the command should not expect a difference in them.